Stable integration intelligence comes from 13 skills and live API data comes from MCP, the Model Context Protocol: that is how one Claude marketplace listing divides the work in its longer description, labelling the arrangement a hybrid architecture. A different count, four skills behind one routing agent, appears in the listing's short summary. Both descriptions refer to the Mercado Pago plugin, an integration toolkit for Claude Code.